**Briefing: under-represented and vulnerable participants in the NIH/FDA protocol template**

Anthropic's Clinical Trial Protocol skill, published in the anthropics/healthcare GitHub repository, includes an NIH/FDA clinical trial protocol template. Its Section 5.5, on recruitment and retention, treats two groups of people separately.

**Historically under-represented populations.** The template asks for specific strategies to recruit and retain these populations. The strategies serve two purposes: meeting the target sample size and conforming with the NIH Policy on Inclusion of Women and Minorities as Participants in Research Involving Human Subjects. A protocol should report how many women and minorities it expects to recruit. On the rare occasions when women and/or minorities will not be recruited, it should give a justification.

The same concern shows in the enrollment figures. The template suggests breaking the target sample size down by gender, race and ethnicity, and age, and estimating the number to be screened, women and minorities included, to reach target enrollment. These numbers can appear in Section 5.5 or in the manual of procedures, and they should agree with Section 9.2, Sample Size Determination.

**Vulnerable participants.** The template's list is not exhaustive. It names pregnant women, those who lack consent capacity (including the mentally ill), prisoners, cognitively impaired participants, children and employee volunteers. If appropriate, Section 5.5 should justify including such participants and the strategy for recruiting them. It should also set out safeguards for protecting them. Writers are told to refer to OHRP guidelines when choosing the study population.

**A warning on scope.** The regulations protecting vulnerable populations apply whenever any participant belongs to a designated population, whether or not the trial set out to enroll that population. The template's example is a participant who becomes a prisoner during the study.

The skill's output is preliminary and is not medical, legal or regulatory advice.